On its second tool round, a video-rendering agent on Claude Opus 5.6 must repeat a hint and also report a full disk. Which notes will the model receive? The request uses turn-scoped system messages from the Claude Messages API (beta header `mid-conversation-system-clear-at-2026-08-21`):

```json
[
  { "role": "user", "content": "Find out why the export failed." },
  { "role": "assistant", "content": [
    { "type": "tool_use", "id": "toolu_01", "name": "read_file", "input": { "path": "export.log" } }
  ] },
  { "role": "user", "content": [
    { "type": "tool_result", "tool_use_id": "toolu_01", "content": "..." }
  ] },
  { "role": "system", "clear_at": "next_user_message", "content": "Request independent reads in one turn." },
  { "role": "assistant", "content": [
    { "type": "tool_use", "id": "toolu_02", "name": "read_file", "input": { "path": "render.cfg" } }
  ] },
  { "role": "user", "content": [
    { "type": "tool_result", "tool_use_id": "toolu_02", "content": "...",
      "cache_control": { "type": "ephemeral" } }
  ] },
  { "role": "system", "clear_at": "next_user_message", "content": "Request independent reads in one turn." },
  { "role": "system", "clear_at": "next_user_message", "content": "The scratch disk is full." }
]
```

The second tool-result message, `messages[5]`, is a later user message, so it clears `messages[3]`: that reminder stays in the array, but its text is no longer delivered. Both `messages[6]` and `messages[7]` reach the model, in order. The cache breakpoint sits on the last `tool_result` block of the preceding user message, because turn-scoped messages cannot carry `cache_control`.